**Q: We created a tier in Claude for government, put our team on it, and everyone's requests are getting refused. Nobody has spent anything yet. What did we miss?**

Check your credits first. A seat tier that your organization creates itself, called a self-managed tier, draws from the credits in the billing account your organization spends from. While that account has no credits, requests from people on the tier are refused, however little each person has spent. The same happens when your organization has reached a spend cap.

So look at two things: whether the billing account holds credits, and whether the organization has hit a spend cap. For future tiers, make sure the billing account has credits before anyone is placed on the tier.